**Q: Isn't an evenly balanced palette on a flat background the tasteful thing to request from Claude Opus 4.6?**

Anthropic's sample `<frontend_aesthetics>` system prompt snippet for frontend design asks for the opposite. It favors dominant colors with sharp accents over timid, evenly spread palettes, and points Claude to IDE themes and cultural aesthetics for ideas. The theme should be cohesive, with CSS variables keeping it consistent, and the fonts should be distinctive rather than generic ones like Arial and Inter. Backgrounds should have atmosphere and depth instead of defaulting to a solid color. The background instruction reads:

```text
- Backgrounds: Create atmosphere and depth rather than defaulting to solid colors. Layer
CSS gradients, use geometric patterns, or add contextual effects that match the overall
aesthetic.
```